**Can I give the `self` entry a tighter blocklist than the agent it comes from?**

No. In Claude Managed Agents (beta, header `managed-agents-2026-04-01`), this entry in the `predefined_agents` list of `subagents` has no web settings of its own:

```json
{"type": "self"}
```

It follows whatever `web_search` and `web_fetch` settings the session's agent currently has, including `allowed_domains`, `blocked_domains`, `max_content_tokens`, and `user_location`. If you update the tools on an idle session, its threads apply the new lists from their next turn. For a subagent with tighter limits, list a separate agent that defines its own `blocked_domains` or `allowed_domains`, which can narrow what the session's agent permits.